A 400 error from the Claude API on Claude Opus 5.5, Claude Opus 5.6 or Claude Sonnet 5.6 can come from the `thinking` parameter. These models reject `disabled`, and they reject `budget_tokens`, the field from the older form `thinking: {type: "enabled", budget_tokens: N}`. The one setting they take is adaptive, as in this Python SDK call:

```python
with client.messages.stream(
    model="claude-opus-5-6",
    max_tokens=64000,
    thinking={"type": "adaptive"},
    messages=[{"role": "user", "content": "Analyze this problem"}]
) as stream:
    message = stream.get_final_message()
```